**How to keep a database connection open in a FastMCP server and start it**

These steps follow the Python MCP server guide in Anthropic's mcp-builder skill. They use FastMCP, the server framework in the MCP Python SDK, and its lifespan management, which initializes things that persist across requests.

**Step 1. Write the lifespan function.** Decorate it with `@asynccontextmanager` from `contextlib`. Setup goes before the `yield`, the yielded dict holds what tools will share, and the code after the `yield` cleans up at shutdown.

```python
from contextlib import asynccontextmanager

@asynccontextmanager
async def app_lifespan():
    db = await connect_to_database()
    config = load_configuration()
    yield {"db": db, "config": config}
    await db.close()
```

**Step 2. Register it.** Pass the function as the `lifespan` argument when creating the server.

```python
mcp = FastMCP("example_mcp", lifespan=app_lifespan)
```

**Step 3. Read it inside a tool.** Give the tool a `ctx: Context` parameter, which FastMCP injects automatically, and look the item up by its key.

```python
@mcp.tool()
async def query_data(query: str, ctx: Context) -> str:
    db = ctx.request_context.lifespan_state["db"]
    results = await db.query(query)
    return format_results(results)
```

**Step 4. Pick a transport and run.** A transport is the mechanism that connects the server to its clients, and the guide lists two main ones. Calling `mcp.run()` with no arguments uses stdio, the default, which fits command-line tools, local integrations and subprocess execution. For web services, remote access or multiple clients, the guide points to Streamable HTTP:

```python
if __name__ == "__main__":
    mcp.run(transport="streamable_http", port=8000)
```